**Q: I count requests in a middleware, and the total is higher than the number of `messages->create()` calls my PHP app makes. Is it a bug?**

Retries can explain it. Middleware in the Anthropic PHP SDK sits inside the SDK's retry loop, so it executes per HTTP attempt rather than per method call. Whenever the SDK retries a request, your middleware runs again.

By default the SDK retries certain errors, such as 429 and 5xx responses, up to two times. A single `create()` call can therefore pass through your middleware three times. Your counter is measuring attempts, and any other work you put in the middleware repeats on each retry in the same way.